A developer laying out the login card for a veterinary appointment service needs to know how much room a "Sign in with Claude" button takes, so that the email field and other sign-in options line up with it.

The Claude button for Claude Platform OAuth (beta) has fixed default measurements. They hold at the default 14-pixel font size, on a page whose root font size is 16 pixels:

| Part | Size |
| --- | --- |
| Height | 40 pixels |
| Padding above and below | 8 pixels |
| Padding at the sides | 12 pixels |
| Corner radius | 8 pixels |
| Border | 1 pixel |
| Logo | 20 by 20 pixels |
| Gap from logo to words | 10 pixels |

The words are set at weight 500 in the system's sans-serif font. She can make her fields 40 pixels high to match, or resize the button through its `font-size` line.